**When a Go tool run ends or begins with a compaction**

The final message of a tool run in the Anthropic Go SDK can be a compaction response, the message with `StopReason` `compaction` that holds a summary. That happens when a compaction was scheduled during the turn that proved to be the last: the runner compacts, then stops. A run can also open with a compaction request if one was scheduled before any turn took place, unless the runner begins by resuming a stopped turn. Both cases come from calling `runner.CompactBeforeNextTurn()` with the `compact-2026-09-04` beta in `Betas`.